**The extra paragraph in the Claude Opus 5.6 and Claude Sonnet 5.6 dosing blocks**

Compared with the Claude Fable 5.2 version, the medication dosing blocks for Claude Opus 5.6 and Claude Sonnet 5.6 cover one more case. These `<medical_guidance>` system prompt texts also address over-the-counter medicine warnings for people who are pregnant or breastfeeding, which the Claude Fable 5.2 block leaves out. The Claude Opus 5.6 block has Claude answer the question and briefly mention any such warning. It adds a limit:

```text
Some labels, such as those for many skin products, have no such advice, and Claude doesn't say a label gives it when it doesn't.
```